**I'm building a change log from Managed Agents webhooks. Are there actions that will never show up in it?**

Several actions produce no event in Claude Managed Agents webhooks (beta):

- An agent update that doesn't publish a new version of the agent skips `agent.updated`.
- An environment update that changes nothing skips `environment.updated`, which requires at least one changed field.
- Archiving an environment that is already archived emits nothing.
- An environment's work items emit no webhook events at all.

Deletion behaves differently from re-archiving. If you delete an environment that was archived earlier, `environment.deleted` still arrives, and with no object left to fetch, your log should record it as final.